Twenty-five dollars equals 2,500 cents, and cents are the unit in which Claude Managed Agents expects a spend cap. A Python developer who wants a session to pause once its consumption at public list rates reaches $25.00 therefore writes `"2500"` as the amount when creating it:

```python
session = client.beta.sessions.create(
    agent=AGENT_ID,
    environment_id=ENVIRONMENT_ID,
    budget={"type": "limit", "max_list_cost": {"amount": "2500", "currency": "USD"}},
)
```

The `budget` argument shown here defines the session budget.